**Limits of the lead/fetcher/writer design**

The lead/fetcher/writer design in Claude Managed Agents (beta) has a fetcher agent read the web, a writer agent make changes, and a lead agent assign tasks. It does not fully block untrusted text. The fetcher's short results, formatted as its system prompt asks, are built from untrusted pages, and the lead can relay them to the writer. Keep the writer's tools on the `auto` or `always_ask` permission policy. The fetcher can also send some of what it reads to sites on its `web_fetch` list and to the search provider in its queries.